"What is this list actually based on?" a medical director asks when his operations team proposes using a ranked set of trial sites in their planning. He will not sign off on an ordering of sites without knowing which factors produced it.

The team's ranking comes from Predictive Site Ranking, a tool in Medidata's MCP Connector for Claude that serves Medidata's Intelligent Trials customers. Medidata's listing in the Claude marketplace names the basis for the ranking. Sites are ranked on indication, meaning the condition the trial addresses; on past performance; and on various study criteria. The purpose is to predict, during protocol planning, which clinical trial sites align with the study's enrollment goals. So the director's answer has three parts: indication, past performance, and various study criteria.